# Runbook review: "Cyber Verification Program shows inactive"

A team drafted this internal runbook for a Claude Console workspace that shows as inactive for the Cyber Verification Program, one of Anthropic's verification programs:

```text
1. Any team member signs in to the Claude Console.
2. Open the workspace, select "Manage," then "Programs."
3. Fix one requirement shown in the Qualifications panel.
4. Done.
```

**Comment on line 1.** Name the role. Viewing and managing grants in the Console is limited to organization Admins, so the person following the runbook should be one.

**Comment on line 2.** The path is correct. For an inactive workspace, this is where the Qualifications panel shows which of the program's requirements are unmet.

**Comment on line 3.** Change "one" to "each." Every unmet requirement should be fixed before trying again. Since the runbook is about the Cyber Verification Program, it should also spell out that program's requirement: data retention has to be turned on for the workspace, and the setting is found under Manage, then Privacy controls.

**Comment on line 4.** The draft stops too early. After the fix, the Admin selects "Rerun," and the result to look for is the status Active.

Revised version:

```text
1. An organization Admin signs in to the Claude Console.
2. Open the workspace, select "Manage," then "Programs."
3. Check the Qualifications panel for unmet requirements.
4. Fix each one. For the Cyber Verification Program, turn on
   data retention under Manage, then Privacy controls.
5. Select "Rerun."
6. Confirm that the program shows Active for the workspace.
```